Preserving every thinking block in a Claude API conversation needs no turn count. A count is an object with `type` and `value`, whereas keeping everything is a plain string. Compare the two Python edits:

```python
# Last 2 assistant turns
{"type": "clear_thinking_20251015", "keep": {"type": "thinking_turns", "value": 2}}

# Every thinking block
{"type": "clear_thinking_20251015", "keep": "all"}
```

The second form is the one that maximizes prompt cache hits. Either goes in the `edits` list of `context_management`, with the beta `context-management-2025-06-27` enabled. The keep-everything setting of thinking block clearing is thus `"keep": "all"`.